**Support reply: "The terminal sits silent, and errors never show"**

Hi Tomás,

You reported two symptoms in your Python listener for Claude Managed Agents (the session event stream, currently in beta). One is expected behavior and the other is a missing branch.

*The silence.* Your loop prints text from `agent.message` events, and those are buffered. The session emits each one only after the model request that produced it completes, so the text appears in whole pieces and not while it is being generated. Your printing code is correct as written: it walks `event.content` and prints the blocks whose type is `"text"`. If you want words on screen during generation, the feature to adopt is previewing responses with event deltas.

*The invisible errors.* A session sends you three kinds of events about its state and the agent's progress: session events, span events and agent events. Their type strings follow the pattern `{domain}.{action}`. You handle one agent event, `agent.message`, and one session event, `session.status_idle`. Errors come through a second session event, `session.error`, which your `match` ignores. Here is the loop with the branch added:

```python
for event in stream:
    match event.type:
        case "agent.message":
            for block in event.content:
                if block.type == "text":
                    print(block.text, end="")
        case "session.status_idle":
            break
        case "session.error":
            error_message = event.error.message if event.error else "unknown"
            print(f"\n[Error: {error_message}]")
            break
```

In this code `stream` is the object from `client.beta.sessions.events.stream(session.id)`. The conditional falls back to the word `unknown` when `event.error` is empty. The loop now has two exits, one for an idle session and one for a reported error.

Regards,
Developer Support